**`processTranscript` and Zoom's built-in transcript stream**

`processTranscript` handles Zoom's built-in transcript stream in the RTMS (Realtime Media Streams) example from the Zoom plugin in Anthropic's knowledge-work-plugins repository. Each message carries `text`, `speaker_id`, `timestamp` and `is_final`. A final segment is saved and can optionally be analyzed with AI, for instance to extract action items. A partial segment updates the live caption in real time.

```javascript
function processTranscript(message) {
  const { text, speaker_id, timestamp, is_final } = message;
  
  if (is_final) {
    saveTranscript({
      speaker: speaker_id,
      text: text,
      timestamp: timestamp
    });
    
    // Optionally analyze with AI
    analyzeWithAI(text);
  } else {
    updateLiveCaption(text);
  }
}
```